# Questions and answers: the screen and the cursor in the Claude computer toolset

These answers concern the computer toolset of the Claude beta Messages API, whose actions work on a screen, mouse and keyboard.

**Which action captures the screen?**
The `screenshot` action does. Its input type is `BetaComputerScreenshotInput`, described as "Take a screenshot of the screen." Config overrides for the action live in `BetaComputerScreenshotConfig`, just as those for `scroll` live in `BetaComputerScrollConfig`.

**Which action reports where the cursor is?**
That is the job of `cursor_position` (`BetaComputerCursorPositionInput`), which gets the cursor's current (x, y) pixel coordinate.

**Why does the current cursor position matter?**
Click actions fall back to it. If `coordinate` is omitted from `left_click`, `right_click`, `middle_click` or `double_click`, the click lands at the cursor's present location. If a coordinate is supplied, the click lands at that pixel position instead. The first three use the button in their name, and `double_click` uses the left button.

**Should `mouse_move` come before a click?**
Its description says to use it only for hovering without clicking, and otherwise to use a click action directly. A hover input looks like this, with illustrative values:

```json
{ "coordinate": [120, 48] }
```

The array in `BetaComputerMouseMoveInput` must contain exactly two numbers. Here they mean 120 pixels from the left edge and 48 pixels from the top edge.

**How is text entered?**
The `type` action (`BetaComputerTypeInput`) types the string in its `text` field on the keyboard.